Step OC-5 of the `tres-wallets-upload` skill (TRES Finance plugin for Claude Code) is the on-chain preview, and it opens with a hard gate: Claude must not render it until Step OC-4 validation and the existing-wallet check against the Tres API are both fully complete. The preview is a plain-text markdown table, not an HTML widget:

```
| # | Name | Address | Network | Tags | Status |
|---|---|---|---|---|---|
| 1 | Treasury Hot | 0xABCD...1234 | ETHEREUM | defi | ✅ New |
```

It comes with a summary line, `X new | Y already exist | Z errors`, and errors are listed below the table by row number.